A developer writing her own multi-agent workflow is tired of helpers that poke at their tools just to see whether they respond. She looks at how Anthropic's code-review plugin, in anthropics/claude-plugins-official, handles this.

Its `/code-review` command states two assumptions that apply to all agents and subagents. The first reads: "All tools are functional and will work without error. Do not test tools or make exploratory calls." Claude is also told to make this clear to every subagent that it launches. The second reads: "Only call a tool if it is required to complete the task. Every tool call should have a clear purpose."

A separate note in the `/code-review` command tells Claude to create a todo list before starting. The instructions she can borrow are therefore these: write the todo list first, assume that tools work, skip trial calls, and pass those tool rules to each subagent.